**Q: We're sizing up a target that sells to a lot of the same accounts we do. I figure that's good for cross-selling but could also cause friction. Does S&P Global's Corp Dev tear sheet see it that way?**

Yes, it treats shared customers as cutting both ways. The Customer Overlap bucket, one of three buckets in the Strategic Fit Analysis of the Corporate Development (Corp Dev) tear sheet in S&P Global's tear-sheet skill, asks whether the target's customers also buy from the acquirer or from the acquirer's industry. The skill's reference file notes that shared customers make cross-selling easier but also bring a risk of channel conflict. It tells Claude to name the shared relationships and explain their implications for the deal.